**Excluding tools from web_fetch URL sources**

Some tools' results can be kept from supplying URLs to a Managed Agents agent's web_fetch tool by naming those tools in an exclusion list. At least 1 and at most 128 tools can be named, and no two entries may share a name. Leaving out nothing is expressed with "all", as an empty exclusion list is rejected. The Anthropic Terraform provider (public beta) shows this list in its `anthropic_beta_agent` data source as `except.tools`, under both `client_tool_results` and `server_tool_results`.

```
tools.agent_toolset_20260401.configs.web_fetch.url_sources.client_tool_results.except.tools
tools.agent_toolset_20260401.configs.web_fetch.url_sources.server_tool_results.except.tools
```